Anthropic can limit or stop service for one end customer of yours on Claude Platform while traffic for everyone else you serve continues unaffected. The measure attaches to that customer's user profile, and some or all inference requests sent with the profile's ID can be refused while it remains open. Whether it takes the form of a restriction or a ban, the measure is called an enforcement action.